**Can Claude Code ping my phone?**

Yes, under two conditions. Claude Code 2.1.110 added a push notification tool that lets Claude send mobile push notifications when Remote Control is enabled and the "Push when Claude decides" config is enabled too. Both are needed.

The same release extended what works from Remote Control clients, which are the mobile and web clients. Three more commands became usable from them: `/context`, `/exit` and `/reload-plugins`.